**In `trajectory/scores.tsv`, is each number the score from one run of a case? I run two reps per case, and I can't tell which one I'm looking at.**

Neither rep on its own: a cell is an average. When you hill-climb a Claude-powered app against a fixed eval (run it, change something, rerun, as in `/claude-api hillclimb`), `trajectory/scores.tsv` is the cross-round history. It has one row per case and one column per round, and each cell holds that case's mean score on the primary metric for that round. Reading along a row shows how a single case moved from round to round. For the grade of an individual rep, open that round's `results.jsonl`, which keeps a separate line for every case and rep.